**Lesson: what each scope lets a Claude Enterprise Admin API key do to members**

One way to learn the member endpoints under `/v1/organizations/users` is to start with a minimal Enterprise Admin API key and add scopes one at a time.

With `read:members`, the key can look at members. `GET /v1/organizations/users` lists the Claude Enterprise organization's members, beginning with whoever was added most recently. `GET /v1/organizations/users/{user_id}` returns a single member whose ID you already hold.

Adding `write:members` opens three operations: `POST /{user_id}` for a role change, `DELETE /{user_id}` for removal, and the beta `POST /{user_id}/sign_out` for signing someone out everywhere.

Adding `write:rbac_groups` lets the role change set `managed`, the role whose permissions come from the custom roles attached to the member's groups. A key with all three scopes can run this Python SDK code:

```python
import anthropic

client = anthropic.Anthropic()

user = client.organization.users.retrieve("user_01AbCdEfGhIjKlMnOpQrSt")
print(f"role: {user.role}")

user = client.organization.users.update("user_01AbCdEfGhIjKlMnOpQrSt", role="managed")
print(f"role: {user.role}")
```

Some limits remain whatever scopes the key holds. The update endpoint assigns only `user` or `managed`. Assigning an administrative role (`owner`, `membership_admin` or `primary_owner`) returns 400, and so does changing the role of someone who holds one. Such members can't be removed through the API either, and their roles are managed in claude.ai organization settings. Role updates also return 400 in organizations whose identity provider manages roles through advanced SSO or advanced SCIM provisioning.